When Anthropic has verified a developer's identity, plugins from that developer are called Verified plugins in the Claude marketplace. One listing that carries this Verified developer tier sits in the Engineering and APIs categories. It is the plugin from AppTweak for exploring that company's API documentation and executing API requests from a coding agent, and it is named AppTweak API.